Visitors to a home goods app often arrive knowing roughly what they want, such as an office setup for under $800, yet leave without buying. The product manager responsible for the app is looking for a way to carry them from that rough idea to a filled basket.

The consumer agent in Anthropic's blueprint for commerce agents on Claude addresses this gap. It embeds a conversational layer in a company's app to help customers move from intent to cart. Five skills are listed for it: catalog search and discovery, planning and shopping lists, cart actions and checkout, customer care, and personalization and memory. In Anthropic's retail demo, a shopper asks for a home office setup for under $800, and the agent searches the catalog, weighs the trade-offs, builds the cart, and remembers details such as a small apartment with no storage for next time.